The EFS beta (Enterprise Frontier Safeguards, a Zero Data Retention offering for eligible organizations on Claude's most capable models) depends on a bucket that the customer owns. Anthropic-managed storage is no substitute. In a workspace that uses it, Anthropic stores the prompts and responses as encrypted copies, and for that reason the workspace does not count as being on EFS.